Kodif's early experiments exposed the limitations of traditional machine learning for customer support, according to Anthropic's case study of the support automation company. In one case, two PhD data scientists spent a month building a ticket classification system. Claude could match or exceed that system with minimal engineering effort. The example appears in the account of why Kodif chose Claude in Amazon Bedrock, where CEO Chyngyz Dzhumanazarov names Claude 3.5 Sonnet as delivering the best accuracy.